Web developer Sofia has Claude Code connect to her browser by default. This afternoon she is refactoring a command-line utility and wants one session with no browser connection, without changing her saved preference and then changing it back.

The `--no-chrome` flag covers this case. In Claude Code, both `--chrome` and `--no-chrome` take precedence over the global config key `claudeInChromeDefaultEnabled` for one interactive session. That key, stored in `~/.claude.json`, sets whether interactive CLI sessions begin with Chrome integration on.

```bash
claude --no-chrome
```

The override also works the other way. A colleague of Sofia's who keeps the key at `false` can start a single session with Chrome integration on:

```bash
claude --chrome
```

Each flag applies only to the session it launches, so the next plain `claude` follows the saved key again.